**Q: My understanding is that the crm-autopilot deal cleanup covers seven checks, not just the activity date. Correct?**

Yes. The deal cleanup example for crm-autopilot, a skill in Anthropic's Small Business plugin, applies every field check from the skill's `cleanup-checklist.md` file to one HubSpot deal, and its review list has seven items:

1. Last activity date
2. Next-step field
3. Deal stage
4. Close date
5. Amount
6. Associated contacts
7. Notes hygiene

In the made-up "Acme Q2 Expansion" scenario, items 1, 2, 4 and 6 produce proposed changes, the deal stage is flagged without a change, and the amount and notes need no action.